The Patrick J. McGovern Foundation, which built the Claude-based grant review tool Grant Guardian, positions AI in two roles: as an operational enabler and as a programmatic lever. Anthropic's case study describes the foundation as creating a future where all philanthropic organizations, regardless of size or resources, can make more informed decisions and support innovative solutions to the world's most pressing challenges. On the operational side are tools like Grant Guardian. On the programmatic side, PJMF focuses on helping grantees use AI for their mission-driven work and trains other funders to evaluate grant proposals that incorporate AI.